**Q: I already run Claude Desktop from the Enterprise Admin Console. Where do the settings for the Excel, PowerPoint, Word, and Outlook add-in live?**

They're on the Office Agents page, which you open on claude.ai under Organization settings, Products, Office Agents. For Claude for Microsoft 365, that page controls Office apps, features, document access policies, and skills. The add-in also uses three other things from the console: the model list, the OpenTelemetry collector, and some of your MCP servers. It uses only servers whose settings meet its conditions, so don't expect all of them to appear. The collector and the servers must allow CORS (cross-origin requests). All of these settings apply only to members who sign in to your organization from the add-in.